SEP-2640, the Model Context Protocol (MCP) Skills Extension (created 2026-04-23, status Final), gives host applications three provenance and inspection guidelines for skills served over MCP. Hosts SHOULD indicate which server a skill originates from when presenting it. They SHOULD let users inspect a skill's content before it is loaded into model context. They MAY also gate loading behind user approval, granted either per skill or per server.